`allowedProviders` limits which API providers a machine may use with Claude Code. An API provider is the route through which Claude Code connects to Claude, such as Claude Console, Amazon Bedrock, Google Cloud's Agent Platform, or Microsoft Foundry. Administrators set the key in endpoint-managed settings, and it requires Claude Code v2.1.285 or later.